A screenshot from a colleague at another company shows a key picker right below the workspace name. On the screen of a developer building a crossword-clue generator, the same page has no picker at all, although her Azure key verified fine.

The difference can be the organization's retention setup. In a Claude Platform organization with legacy zero data retention (Legacy ZDR), attaching a customer-managed encryption key (CMEK) takes two extra clicks on the Data retention page in the Claude Console. After selecting the workspace, select **Standard data retention**, which makes **Encryption key** appear. Choose the key and click **Save**, then click **Accept** on the data retention terms. Attaching the key can't be reversed, since it can't be removed from the workspace or replaced.